Context from one legal matter must not leak into another: that is the requirement for practitioners in private practice, from solo lawyers to small and large firms, who serve many clients at once. The regulatory-legal plugin in Anthropic's claude-for-legal GitHub repository meets the requirement by managing files. The piece responsible, which describes itself as a thin file-management layer for these multi-client practitioners, is the `matter-workspace` skill.